**Troubleshooting: a Plugin version upload fails in the Claude Enterprise Plugins API**

*Symptom.* A request to `POST /v1/organizations/plugins/{plugin_id}/versions`, the endpoint that adds a version to an organization-owned Plugin, comes back with an error status instead of 200.

*Rule out availability first.* The Plugins API serves Claude Enterprise organizations only. Claude Platform (Claude Console) organizations and organizations with HIPAA readiness enabled cannot use it.

*Find the code.* Open the response body and read `error.details.error_code`. The HTTP status alone is not enough, because several codes share one status. The endpoint can also return the general HTTP errors that apply to every API method, so a failure may match none of the rows below.

| Status | `error.details.error_code` |
|---|---|
| 400 | `cmek_key_disabled` |
| 400 | `cmek_key_network_blocked` |
| 400 | `unsupported_charset` |
| 403 | `sandbox_egress_restricted` |
| 409 | `skill_name_taken` |
| 503 | `registration_pending` |

*Status 400.* Three different codes arrive with this status, so record which of the three was returned.

*Status 403.* The one endpoint-specific code here is `sandbox_egress_restricted`.

*Status 409.* `skill_name_taken` applies when the Plugin sits in the organization's library marketplace. The upload was refused because it adds a skill whose name matches an organization skill that the Plugins API does not list. Searching through this API will therefore not reveal the other skill; read the clashing name from `details.skill_name`.

*Status 503.* `registration_pending` is not a lost upload. The version has been stored, but it cannot be used yet. Creating another version on the same Plugin later completes it.